`low`, `medium` and `high` are the effort levels at which Claude Haiku 5.5 can respond with no thinking, using `thinking: {"type": "disabled"}`. A gentler option keeps thinking and shrinks it by lowering effort. Do neither, and Claude Haiku 5.5 thinks by default, with those tokens charged against the request's output limit. That limit is `max_tokens` in the Claude API, `MaxTokens` in Go and C#, and `maxTokens` in PHP and Java.